**Can my bootstrap server change its own URL in its response?**

*We're moving hosts. I figured I'd return a new `bootstrapUrl` in the JSON and Claude Desktop would follow it. Nothing happened.*

That's expected. Claude Desktop ignores `bootstrapUrl` when it appears in a bootstrap server's response. The keys `bootstrapEnabled`, `bootstrapUrl`, `bootstrapOidc` and `bootstrapHeaders` are all MDM only, meaning you can set them only in an MDM (mobile device management) profile or in the local configuration file. They tell the app whether to fetch, where to fetch from and how to authenticate to your server, and the server's response can't change them. To move hosts, update `bootstrapUrl` in the MDM profile or local configuration file on each device.